**My MCP tool result has `structured_content` filled in but no text blocks. What does Claude get to see in that case?**

That depends on your client. The Python "Build an MCP client" tutorial serializes the structured content to JSON and sends it to Claude as a text block. It does so only when the `CallToolResult` has `structured_content` and contains no non-empty `TextContent` block:

```python
has_text = any(isinstance(block, TextContent) and block.text for block in result.content)
if result.structured_content is not None and not has_text:
    content.append({"type": "text", "text": json.dumps(result.structured_content)})
```

`result` is the tool result, and `content` is the list of Messages API blocks for the `tool_result`. A `TextContent` block with an empty string doesn't count as text. When the result includes non-empty text, the JSON block isn't added.